**Q: I've built several LLM-graded evals, and mine pass any answer that contains the key point. Does the judge in the Claude Cookbook RAG guide ever fail an answer that includes the right point?**

It did once in this way during the recorded run of the Retrieval Augmented Generation (RAG) guide, published July 2, 2024. Claude 3 Haiku generated the answers and Claude 3.5 Sonnet judged them against reference answers.

One generated answer correctly said that Claude's response could be pre-filled using the assistant role. It also added claims about system prompts, simulating conversations, and `max_tokens` that the reference did not mention. The judge treated these as unverified and possibly misinformation about the documentation. Saying it wanted to be strict about accuracy, it marked the answer incorrect even though the core point was present.